A physics tutor has spent hours building practice problems with Claude in one conversation. He is about to send another request and wants to know what happens to it if the conversation has nearly run out of room.

The process that handles it is compaction, which triggers as the context window (the model's maximum context size) nears its limit. It runs in three steps:

1. The app notices and withholds his next turn, so that it doesn't send a request that might overload the window.
2. The conversation so far goes to Claude with a prompt asking for a summary of everything that has happened.
3. The summary replaces the conversation history, and his withheld query is passed to Claude for a response.

His request is therefore answered, working from the summary. Since summaries may drop details, he should check anything that depends on an early problem's exact wording.